"Our organization was approved for relaxed safeguards, so the Mac app inherits them, right?" The question comes from a product owner whose network-diagnostics tool calls Claude from each customer's computer with no API key.

It doesn't inherit them. The tool authenticates with App Attest, which gives genuine iOS and macOS installations a token for the Claude API. Such an app can call any Claude model that's available to all customers. It can't use relaxed safeguards, and it can't use models that need special access, such as Claude Mythos models.

The reason is that anyone can install the app. The limit holds even when the organization has that access through the Cyber Verification Program or a similar program. The team should plan around a model available to all customers, using the Claude for Foundation Models Swift package (beta, requiring the OS 27 betas).